After an admin clicks **Add** on the Claude Console's Admin keys page, a secret appears on screen, and that is the only opportunity to see all of it. The next step is to copy the value into a secrets manager before leaving. The prefix `sk-ant-admin01-` at the front of the string marks it as the secret of a Console Admin API key, the credential for managing a Claude Console organization.